# Troubleshooting: Version Constraint Problems With Claude Code Plugin Dependencies

A Claude Code plugin can depend on another plugin and restrict it to a version range such as `~2.1.0`. For git-backed dependencies, ranges resolve against tags named `<plugin-name>--v<version>`. The examples below use a dependency called `secrets-vault`.

**The install fails with `Dependency "secrets-vault@your-marketplace" has no git tag satisfying`.**
The dependency has its own repository, and none of its tags falls inside the declared range. Check that its maintainer tags releases.

**The plugin installed but stays disabled.**
Run `claude plugin list`. A line like `Requires "secrets-vault@your-marketplace" ~2.1.0, installed 3.0.0` can appear when the marketplace references the dependency by a relative path and no tag matched. In that case Claude Code installs the marketplace's current copy, checks the range at load, and keeps the dependent plugin disabled if the copy is out of range.

**Installing a second plugin fails with `has conflicting version requirements`.**
Two plugins want incompatible versions of one dependency, for instance `~2.1` in an installed plugin A and `~3.0` in the new plugin B. Plugin B's install fails, while plugin A and the dependency remain unchanged.

**A shared dependency stopped updating.**
Open `/plugin` and look at the **Errors** tab. When the ranges of the installed plugins don't overlap, auto-update leaves the dependency at its current version, and an entry on that tab names the constraining plugin.

**The dependency is turned on in claude.ai, yet it doesn't count.**
A plugin enabled from a claude.ai account meets a dependency entry only when the dependent plugin also loads from claude.ai. Authors who direct users to turn their plugin on from claude.ai should tell them to turn the dependency on there as well, or to install it from its marketplace.